The manager of a small design studio keeps a shared file of AI tips that his staff have collected. It has grown into an unsorted list, and new hires can't tell which skills they are supposed to learn from it.

Anthropic's AI Fluency Framework, also called the 4D Framework, offers a structure to sort by. It breaks AI Fluency, meaning effective, efficient, ethical, and safe interaction with AI systems, into four competencies: Delegation, Description, Discernment, and Diligence. He can use those four names as the headings for onboarding. The competencies are interconnected and interlocking, so they should be taught as parts of one skill and not as four unrelated topics. The 12-minute video in "The 4D Framework," a lesson in Claude Academy's AI Fluency for Creative Work course, examines each one.